**Which field says if compliance logging is on?**

That is `compliance_api_logging_enabled`, returned in the `settings` array of the Anthropic Compliance API's effective organization settings endpoint:

```
GET /v1/compliance/organizations/{organization_id}/settings
```

It reports whether compliance logging is on for the organization named in the path. The setting is omitted on plans without the Compliance API, so a script that looks it up by name can't assume the entry exists. Handle three outcomes: logging is reported as on, logging is reported as off, or the entry is absent. Like the other values from this endpoint, it shows the state currently in force after all policies are applied.